Where user feedback is concerned, Anthropic's product-management plugin ships with an Intercom MCP server and names Productboard, Canny and UserVoice as alternatives. The plugin, part of the knowledge-work-plugins repository on GitHub, describes workflows by category, so its files refer to the connected feedback tool as `~~user feedback`.